**The "From" changes in a self-hosted Claude Managed Agents upgrade**

The "From" changes, with headings such as "From 0.18.0", are per-release lists of adjustments for upgrading self-hosted Claude Managed Agents to 0.20.0. Begin with the newest listed release, work backward, and stop after the list for the release you run. Unless an item says otherwise, act before the maintenance window and edit only the new release's files. The old release doesn't start with a setting that it doesn't support.